Three teams at a ticket-resale company all say that they use Claude Sonnet 5.5 "on AWS", yet their config files hold three different model names. A new platform engineer takes this for sloppiness and opens a pull request to unify them.

The differences are correct, because the model ID depends on the offering being called:

| Offering | ID for Claude Sonnet 5.5 |
| :-- | :-- |
| Amazon Bedrock | `anthropic.claude-sonnet-5-5` |
| Amazon Bedrock (bedrock-runtime) | `global.anthropic.claude-sonnet-5-5` |
| Claude Platform on AWS | `claude-sonnet-5-5` |

Only the two Amazon Bedrock offerings add a prefix, and their prefixes are not the same. Claude Platform on AWS takes the bare ID, which is also what the Claude API, Microsoft Foundry, and both Google Cloud offerings (Google managed and Anthropic managed) expect. The engineer should store one ID per offering and close the pull request.